Claude Fable 5.2's data retention rule is 30 days. The Claude API checks it per organization or workspace: when 30-day retention is missing, a request to `claude-fable-5-2` comes back as a 400 `invalid_request_error`. The rule also limits legacy zero data retention (Legacy ZDR) arrangements. Claude Opus 5 can be used under Legacy ZDR, while Claude Fable 5.2 can't, unless Anthropic has expressly authorized it.